Kofi writes Go for a tutoring startup. He wants one container of saved notes per course on the Claude API, and he is looking for where in the client such containers are created and managed.

The place in the Anthropic Go SDK is the beta service `client.Beta.MemoryStores`. A memory store is the container that individual memories live in. `New` creates one with POST `/v1/memory_stores`, and `List` reads the collection with GET `/v1/memory_stores`. `Get` and `Update` address a single store at `/v1/memory_stores/{memory_store_id}`, using GET and POST respectively. `Delete` and `Archive` complete the six methods.

Two sub-services sit beneath it. `client.Beta.MemoryStores.Memories` handles the entries in a store, and `client.Beta.MemoryStores.MemoryVersions` handles their versions. Kofi calls `New` once per course and then adds the notes through `Memories`.